In VS Code, Claude Code plugins are installed from a view with **Plugins** and **Marketplaces** tabs. You search on the first tab, press **Install**, and pick one of three scopes: **Install for you**, **Install for this project**, or **Install locally**. An empty **Plugins** tab is fixed by adding `anthropics/claude-plugins-official` under **Marketplaces**. The view is called **Manage plugins**, and entering `/plugins` in the Claude Code panel's prompt box brings it up.